The Zoom Chatbot API is the Zoom Plugin API Selection Guide's recommendation for bot-style work in Zoom Team Chat. The guide lists six situations for it: building an interactive chatbot, needing rich message formatting (cards, buttons, forms), handling slash commands such as `/weather`, responding to button clicks or form submissions, integrating LLMs such as Claude or GPT, and sending scheduled notifications.